**My reevaluation in TRES Finance failed with a "locked period" error. What does that mean?**

It means the timestamp you used falls within a locked accounting period. The tres-cost-basis skill in the TRES Finance plugin for Claude Code covers this in its guardrails: if a mutation (a GraphQL write, such as creating a reevaluation) fails with a "locked period" error, Claude is told to inform the user that the timestamp is inside a locked accounting period and that they may need to unlock it first. For a reevaluation, check the `timestamp` value you submitted, for example `"2024-12-31T23:59:59Z"`, against the periods your organization has locked.